`data-consolidate`, the skill in Anthropic's Claude for Manufacturing plugin that joins plant data, gets its machining details from `### Machining data`, a part of the `## Plant context` block that the `onboarding` skill writes. That includes the machine class to work center and cell map, the time units, and anything else it reads about machining. Where `### Machining data` is absent, the skill tells Claude to say so once and carry on without it.